**A developer signed in to our organization from Claude Code, and now package installs fail whenever Claude runs them. What did we break?**

Look at **Allowed egress hosts** on the **Capabilities** page of the Enterprise Admin Console, under **Organization settings > Desktop 3P**. If that list of hosts is filled in, Claude Code runs Claude's shell commands in a sandbox on macOS, Linux, and WSL2. A command that needs a host outside your list fails, and a package install is a typical example. Two kinds of list have no effect in the terminal: a list that has a `*` entry, and a list whose only entries are **Package managers** and **Public web pages (web fetch)**. Check the list against the hosts that developers' commands need.